Tomás, a developer at a market-research firm, treats every API response as a finished answer, and some of his reports stop in the middle of the research. He needs a rule for when to continue, when to stop and when to fail.

In the Claude Messages API, `stop_reason` supplies that rule. With server-side tools, a call can return `pause_turn` as a checkpoint. The Claude Cookbook's agentic search loop (Python SDK) finishes only on `end_turn`, joining the text blocks into the final answer. On `pause_turn` or `max_tokens` it calls the API again after appending the response. Any other stop reason raises a `RuntimeError`, as does running past `max_turns`, which defaults to 100 in that harness.

```python
for turn in range(max_turns):
    with client.beta.messages.stream(**request) as stream:
        response = stream.get_final_message()
    # append response.content to messages as an assistant turn here
    if response.stop_reason == "end_turn":
        return "".join(
            b.text for b in response.content if getattr(b, "type", "") == "text"
        )
    if response.stop_reason not in ("pause_turn", "max_tokens"):
        raise RuntimeError(f"unexpected stop_reason={response.stop_reason}")
raise RuntimeError(f"did not finish within {max_turns} turns")
```